**Volume or hand-graded quality in a Claude test suite**

A team designing an evaluation for a Claude application may have to choose between a small set of test cases carefully graded by humans and a much larger set scored without human reviewers. The reference answer recorded in Anthropic's Claude Cookbook RAG (retrieval augmented generation) guide, dated July 2, 2024, favors volume. Even when the human grading is of high quality, the better option is the bigger collection of test cases paired with automated grading.